# How to set up ZDR for your end customers on Claude Platform

These steps let a company offer zero data retention (ZDR) to its own customers ("end customers"). They apply to Claude Platform, Claude Platform on AWS, and Claude Models on Google Cloud, whether Anthropic managed or Google managed. Amazon Bedrock has its own procedure.

**Prerequisites.** You need an organization for end-customer traffic, a user profile ID on requests for each end customer you offer ZDR to, and an admin who can accept the terms. Getting the terms doesn't have to wait until the first two are finished.

1. **Get the terms.** Open Anthropic's Verification Portal at portal.anthropic.com/programs/platform-terms and look under **Platform Zero Data Retention terms**. For an organization on Claude Platform on AWS or Claude Models on Google Cloud (Anthropic managed), open the portal from the Claude Console. If no terms appear, ask your account team whether you can offer ZDR, which terms apply, and how to accept them. Without an account team, ask the Anthropic sales team. On a cloud platform, contact your account team before accepting.

2. **Have an admin accept them.** Check first whether you have Legacy ZDR. If you do, acceptance in the portal switches on access with ZDR to the covered models in each workspace that lacks 30-day retention, across the organizations that serve your end customers. Review how to separate eligible traffic beforehand. If your organizations are linked in the portal, one acceptance in an organization on the Claude API covers all linked organizations set to **Customer use**, other than HIPAA-ready ones.

3. **Check eligibility and move traffic.** Determine which end customers are eligible, mark them, and move their requests.

Tell an end customer that ZDR applies only after access is on, their eligibility is recorded, they are marked, and their traffic has moved.